**If an MCP server fills in the answers ahead of time, doesn't the server effectively decide what my client sends back?**

No. A `default` in an elicitation request, where a tool asks the user for information on demand, is a suggested starting value for a form field. SEP-1034, the Model Context Protocol proposal created on 2025-07-22 that extended defaults to string, number and enum fields, says that clients retain full control over what data is sent to servers. A server handling an email reply might propose `"john@company.com"` for a CC field, yet the client still governs what is transmitted. A client without support for defaults may ignore the field altogether. SEP-1034 is kept as a historical record, so consult the current MCP specification for binding requirements.